**`chmod 644` on a private key looks like a typo to me. Should the MCP tunnel's `data/tls.key` be locked down to the owner instead?**

It isn't a typo. In the manual Docker Compose install of MCP tunnels on Claude Platform (research preview), you generate `data/tls.key` on the host, so the file is host-owned. The `mcp-proxy` container runs as the non-root UID `65532` and sees the key through a bind mount of `./data`. Without the world-read bit, that container cannot open a host-owned file, so the reference steps include:

```bash
chmod 644 data/tls.key
```

Run it after creating the server key and before `docker compose up -d`. This compose setup is one reference approach, and adapting it to your organization's security requirements is your responsibility.